A team lead, Ingrid, builds one Claude Code footer for everybody that shows the reasoning level, the editing mode and the active agent. On most teammates' machines, two of the three slots read "null".

Her status line script reads session JSON on stdin, where each of these objects depends on a condition:

- `effort` appears only when the current model supports the reasoning effort parameter. Its `level` is `low`, `medium`, `high`, `xhigh` or `max`.
- `vim` appears only when vim mode is enabled. Its `mode` is `NORMAL`, `INSERT`, `VISUAL` or `VISUAL LINE`.
- `agent` appears only when running with the `--agent` flag or with agent settings configured. Its `name` is, for example, `"security-reviewer"`.

Most of her colleagues use neither vim mode nor an agent, so Ingrid prints only the values that exist:

```bash
jq -r '[.effort.level // empty, .vim.mode // empty, .agent.name // empty] | join(" ")'
```